Preventing drift and evaluating future models both call for evaluation sets that stay current. For that reason Anthropic's August 2026 "Claude Code guide for startups" advises every startup to keep several sets of evals covering its key use cases and to refresh them on a regular basis. The advice is drawn from Cainex's diligence in checking its agent's accuracy against a collection of verified question-answer pairs, which the guide calls a "golden set."